A privacy team with no connectors set up can still use the core features of Anthropic's privacy-legal plugin, because file access is enough for them. Where a feature needs an integration that is absent, it drops to a manual alternative instead of breaking without notice. The integrations in question are Slack, scheduled-tasks, and document storage through Google Drive or SharePoint, and the part of the plugin that checks them and explains this to the user is the cold-start-interview skill in the claude-for-legal repository.